**Q: I'm nervous about forced updates. If Claude is halfway through a long task in Claude Desktop when the update deadline arrives, does the app restart and cut it off?**

It doesn't. The enforced restart, which Claude Desktop performs when a downloaded update still isn't installed at the end of the enforcement window (72 hours by default), waits while Claude is working on a task. It also waits while the update server gives no answer.

Both waits apply with or without `autoUpdaterEnforcementHours`, the key that shortens the window to between 1 and 72 hours. Setting that key removes the wait for a pause in the user's activity, but it doesn't remove the wait for a running task or an unresponsive update server.